**Q: Am I right that the claude-quickstarts PR review crew won't review pull requests that come from forks?**

Yes. In the `review.yml` workflow of the pull request review crew (`pr-review-crew/` in anthropics/claude-quickstarts), the crew job runs on each ready pull request from a branch of the same repository, and pull requests from forks are skipped. Two other kinds are skipped as well: Dependabot's pull requests, and the crew's own stacked pull requests, which come from branches named `review-crew/pr-N` and target another branch. When the crew job does run, it holds the model key and a read-only token, and it executes the pull request's code only inside the sandbox.